On registration day, a university's course-advising product has hundreds of students talking to agents at once. In one conversation, everything halts: a seat-availability lookup doesn't return, and the thread makes no other progress. The developer considers adding code to resend the lookup.

The product runs on Claude Managed Agents with async tools (beta, header `managed-agents-2026-04-01`), in which the agent starts scripts that make tool calls. One cause that fits the symptom is a rate limit on the organization's sessions. In that case the server retries the script's call later by itself, so resend code isn't needed for it. Until the retry, the thread does nothing else, which is why the pause covers more than the single lookup.

The interface should allow for such a pause, for example with a "still working" notice, instead of reporting the lookup as failed.